**`tool_choice` as a per-request off switch**

`tool_choice` is the Claude API request parameter to change when tools should be unavailable for one call:

```json
"tool_choice": {"type": "none"}
```

On models with preserved thinking, such as Claude Opus 5.6 and Claude Haiku 5.5, Claude keeps its thinking from earlier turns only while the content before that thinking is unchanged. The request therefore still carries the same `tools` array as every previous one. Taking definitions out of that array would make the conversation's existing thinking invalid.